Under 5 minutes per review, down from 30-60 minutes, and auto-approval for 40-60% of clear-cut cases: these figures are the stated value proposition of a payer-side prior authorization tool. They appear in the SKILL.md of `prior-auth-review-skill` in Anthropic's GitHub repository anthropics/healthcare, which reads, "Reduce PA review time from 30-60 minutes to under 5 minutes. Enable auto-approval for 40-60% of clear-cut cases." PA stands for prior authorization.